D5 and D7 are two of the eight disciplines in the 8D report that the root-cause-capa skill drafts as part of the Claude for Manufacturing plugin. They work at different scopes. D5, "Chosen corrective actions", fixes the specific problem under investigation, with each action traceable to the link in the causal chain that it breaks. D7, "Prevent recurrence", is the system-level change that stops the whole class of problem. The skill's 8D reference puts the contrast in two sentences: "D5 fixes this problem. D7 stops the class of problem."